The author of a knitting-pattern chat companion leaves the cache marker on the first message forever, reasoning that relocating it would change the prompt and ruin the cache. The growing conversation after that message is processed uncached each turn.

Moving a `cache_control` marker forward between consecutive Claude API requests is not an invalidator. Blocks that were marked in earlier requests still produce cache hits. The multi-turn pattern relies on this: place the marker on the last content block of the most recently appended turn, and each following request reuses the prior conversation.

```
messages[-1].content[-1].cache_control = {"type": "ephemeral"}
```

The same fact matters when debugging. A moving marker always differs between adjacent request payloads, so that line in a diff is noise. Strip the markers first and look for other differences in the part both requests share.